Tool execution for an agent built with Claude Managed Agents does not have to run in Anthropic's infrastructure. Since May 19, 2026, a developer who wants the agent's tools to execute elsewhere has an alternative, which is called a self-hosted sandbox. Ten days after that release, self-hosted sandboxes were also made available on Claude Platform on AWS.